Returning to Claude Fable 5, Fable 5.1, or Fable 5.2 after a blocked request moved the conversation to another model can lead to a second switch. The Fable safeguards may react again as long as the request that was first blocked remains in the conversation, so it often helps to edit the previous message before trying again. The return is not automatic: the selection remains on the model that took over until the conversation ends or the user changes it. That change is available at any point in the model picker.